The Core Maintainer group of the Model Context Protocol (MCP) project, which steers the specification and project direction, meets every two weeks to discuss and vote on proposals and to cover any other topics needed. Smaller proposals can be discussed and voted on in the shared Discord server if needed. The Lead Maintainer, Core Maintainer and Maintainer group should attempt an in-person meeting every three to six months.